Two developers at a travel-guide company disagree about their search feature. Both want Claude to reorder the retrieved destination write-ups by relevance, a technique called LLM-based re-ranking. Leilani's prototype has Claude send back the best write-ups word for word. Oren's labels each write-up with a short code beforehand and asks for just the codes.

Oren's design is much faster, and it is the approach in the Claude Academy course "Claude with Amazon Bedrock". When every text chunk has a unique ID assigned ahead of time, Claude only has to return a simple list:

```
["1p5g", "51n3", "ab83"]
```

Leilani's version makes Claude copy entire document sections, and the application waits while that text is produced. The ID list carries the same ordering, from most relevant to least, in a few characters per document.